Elixir LS, the Claude Code plugin that integrates the ElixirLS language server, activates automatically once it is installed and the user works with Elixir files. ElixirLS then runs in the background. According to the plugin's Claude marketplace listing, the background server gives Claude deeper insight into the code's structure, its types and potential issues.